**I removed a channel from Claude Tag, someone mentioned Claude the next day, and it replied. Why is it back?**

Once removed, a channel has no settings of its own, so whether Claude is on comes from inheritance, for example from its Slack workspace. Removal leaves that inherited value untouched.

In your case the inherited value was on. Claude then answers the next mention, and that mention sets the channel up afresh: it gets a new ID, carries no settings of its own, and has none of the memory that was deleted. Had the inherited value been off, Claude would have stayed off in the channel. This applies to removals made with the Claude Tag API, a beta for Claude Enterprise organizations.